It's late, and a volunteer who maintains a community radio station's computer has ten minutes to get a memory tool for Claude onto the machine. He wants a single command he can paste into a terminal.

Perseus Vault, the persistent memory plugin on the Claude marketplace, installs in one line:

```sh
curl -sSf https://raw.githubusercontent.com/Perseus-Computing-LLC/perseus-vault/main/scripts/install.sh | sh
```

The command uses `curl` to fetch `scripts/install.sh` from the `main` branch of the Perseus-Computing-LLC/perseus-vault repository on GitHub, then pipes that script to `sh`, which runs it. He has no Docker or Postgres to set up alongside it, because Perseus Vault is a single Rust binary with an embedded SQLite database.